**I figured Claude Tag's security review was built in and always running. Our threads never mention any findings, though. Did we break something?**

One likely cause is that the review was never turned on. It comes from Anthropic's **Security Guidance** plugin, which is off by default in Claude Tag. An admin adds it in one of two places: the **Skills and plugins** tab, found under **Claude's access** in **Organization settings > Claude Tag**, or a bundle's page.

A plugin added on the tab applies to all of Slack, and you can limit it afterward with **Assign access** on its page. Added to a bundle, it applies wherever that bundle does. New threads in the covered Slack channels pick it up, while threads already running keep their original plugins, so test in a fresh thread.